**Q: New to the Compliance API here. Skills get security scanned, and I gather an admin can wave one through anyway. Do those two things show up separately?**

They do, as two activity types in `GET /v1/compliance/activities`. `claude_skill_security_scan_completed` is recorded when a security scan of a skill completes and produces a verdict. `claude_skill_security_scan_override_updated` is recorded when an administrator allows a skill version despite its scan's verdict, and the same type is used when that allowance is revoked. An override activity therefore doesn't always mean that a version was let through.

If the skill works as a plugin, look for `claude_plugin_security_scan_completed` and `claude_plugin_security_scan_override_updated`, which are recorded instead.

```
GET /v1/compliance/activities?activity_types[]=claude_skill_security_scan_override_updated
```